# Briefing: enum spelling in the Zoom Video SDK for Windows

**Subject.** C++ enum values in the Zoom Video SDK for Windows do not share one naming style. Three enums from the Windows API reference in the partner-built Zoom plugin for Claude (anthropics/knowledge-work-plugins) show three different styles.

**Type name, underscore, suffix.** Video resolution is expressed by `ZoomVideoSDKResolution`. Its five values, in declared order, are `ZoomVideoSDKResolution_90P`, `ZoomVideoSDKResolution_180P`, `ZoomVideoSDKResolution_360P`, `ZoomVideoSDKResolution_720P` and `ZoomVideoSDKResolution_1080P`. Each ends in a capital `P`. The list goes directly from 360P to 720P, and 1080P is the highest entry.

**Type name and suffix joined.** The memory mode for raw data is expressed by `ZoomVideoSDKRawDataMemoryMode`, which has a stack value and a heap value. They are spelled `ZoomVideoSDKRawDataMemoryModeStack` and `ZoomVideoSDKRawDataMemoryModeHeap`, with no underscore anywhere in either name.

**Shortened prefix.** The recording enum is named `RecordingStatus`, without `ZoomVideoSDK` at the front, and its values leave out the word `Status`:

```cpp
enum RecordingStatus {
    Recording_Start,
    Recording_Stop,
    Recording_Pause,
    Recording_Connecting,
    Recording_DiskFull
};
```

**Points to check in code review.**

- Resolution values need the underscore before the number.
- Memory mode values take no underscore before `Stack` or `Heap`.
- Recording values begin with `Recording_`, and `DiskFull` is written as one word.
- The counts are five resolutions, two memory modes and five recording states.